Each separate token movement inside a blockchain transaction appears in TRES Finance data as its own sub-transaction. Such a record tells the Claude Code skill `tres-tx-story` which token moved (`asset.assetClass.symbol`), how much of it (`amount`), and what it was worth in USD (`fiatValue`). It also gives the internal wallet the movement belongs to (`belongsTo.name`), the counterparties (`sender.identifier`, `recipient.identifier`) and the kind of movement (`type`, for example TOKEN_TRANSFER or GAS). These sub-transactions are the entries of the transaction's `children[]` array.